The Claude Tag analytics page at `claude.ai/analytics/claude-tag` divides an organization's channel spend into four categories: **Engaged**, **Proactive**, **Scheduled** and **Monitoring**. The split shows which kind of work Claude does in Slack is driving spend. Engaged covers threads where someone addressed Claude, Proactive is work Claude began on its own, Scheduled is recurring scheduled work, and Monitoring is Claude reading its channels, which isn't billed. Shares shown for the categories are approximate.